Migrating extended thinking code is necessary when a Claude Messages API integration sets `budget_tokens`, a fixed thinking budget, and moves to adaptive thinking. Adaptive thinking takes no `budget_tokens`, because Claude determines for each request whether to think and for how long. The adaptive form of the parameter names only a type:

```python
thinking={"type": "adaptive"}
```

That line is an argument to `client.messages.create` in the Python SDK. The Extended thinking migration guide explains how to move code that still sets a budget.